**Two routing profile types with five actions each**

Five actions applied to two kinds of profile give 10 operations in the Zoom Contact Center API. A developer can list, create, get, delete or update (with PATCH) consumer routing profiles, and can do all of the same with agent routing profiles. In the endpoint inventory that the partner-built Zoom plugin for Claude keeps in the anthropics/knowledge-work-plugins repository, these 10 operations make up the Routing Profiles tag.